**I want to move some contacts out of Common Room without emailing anybody yet. What are my options in the contact-actions skill, and is there any risk?**

Two actions are listed as sending no messages in any of their uses. The add_to_call_list action adds contacts to a dialer call list. The export_to_crm action creates or updates records in the CRM, and its caution is that it overwrites fields on records that already exist there. The export_to_crm action has a second use as well: it can add people to Outreach as prospects without placing them in a sequence, and that sends no messages either.